**I want to project the check for my class, and my understanding is that the answer key won't show up anywhere on the slides. Is that how the check-for-understanding skill is set up?**

Yes. Anthropic's k12-check-for-understanding skill tells Claude to keep answers and teacher notes off the deck entirely. Each check item gets its own slide carrying the prompt, any figure and the choices, sized large enough to read from the back of the room. The instruction is explicit: "Nothing else goes on the deck — no answers, no notes for the teacher." The answers live in the separate teacher guide, which includes each item's answer and interpretation table, so the projected slides show students only what they need to respond.